Where the requests go decides which Anthropic TypeScript package a project needs. When an application talks to the Claude API directly at api.anthropic.com, the package to use is `@anthropic-ai/sdk`. When the application instead reaches Claude through Microsoft Azure AI Foundry, using a Foundry resource, the right choice is the Anthropic SDK for Microsoft Foundry, published as `@anthropic-ai/foundry-sdk`.